**Where do bad scans and outdated statements get noted in the Claude for Financial Advisors analyst handoff?**

They go in Data Quality Flags, the second section of the analyst handoff template in the plugin's prospect-intake skill. It is a three-column table that names the account or line item, the flag that applies, and a note with the detail. Four flag types are listed: illegible/partial scan, missing cost basis, stale statement date, and duplicate account.

```
| Account/Line Item | Flag | Note |
|---|---|---|
| [account or holding] | [illegible/partial scan · missing cost basis · stale statement date · duplicate account] | [detail] |
```

A bad scan falls under illegible/partial scan, and an outdated statement falls under stale statement date.